Broad rules to ask first, instructions to always delegate, and lines saying "treat earlier answers as done" are all flagged when Claude Code 2.1.335 audits a prompt. Guidance about stopping early is handled differently: where the model needs it, the audit keeps it. These behaviors came as an improvement in that release to the existing `/claude-api prompt-audit` command.